Max output for Claude Haiku 4.5 is 64K tokens, a figure that describes the limit on the synchronous Messages API. The model's context window is larger, at 200K tokens, or roughly 150k words. On the input side, Claude Haiku 4.5 takes both text and images. On the output side, it returns text, so an image can go into a request, but the reply comes back in written form.